After switching a patent-search summarizer from Claude Opus 5.6 to Claude Fable 5.1, a Build-tier team kept its client-side throttle at 5,000,000 input tokens per minute. Now 429 errors arrive long before the throttle engages.

Claude Fable models have lower token rate limits on the Claude API. The standard input tokens per minute (ITPM) and output tokens per minute (OTPM) are:

| Tier | ITPM | OTPM |
| --- | --- | --- |
| Start | 500,000 | 100,000 |
| Build | 1,500,000 | 300,000 |
| Scale | 4,000,000 | 800,000 |

The throttle belongs at 1,500,000 ITPM and 300,000 OTPM. Claude Fable 5.1 shares this allowance with Claude Fable 5, while Claude Fable 5.2 has a separate allowance of the same size. These figures don't cover Claude Mythos 5.2, Claude Mythos 5.1, or Claude Mythos 5, which share their own set of limits.